**Decision Guide: Four Choices Pendo Made in Building an Agent Product**

A team planning an agent-based product can compare its own answers with those of Pendo, the product analytics company behind Novus. Novus detects and fixes usability issues in customer applications and runs on Claude Managed Agents, Anthropic's APIs for cloud-hosted agents. Pendo's positions below come from a customer Q&A between Anthropic and Zain Lakhani, its Chief AI Officer.

**What is your company's own expertise?** Pendo concluded that it is not a coding agent company and has no wish to become one. What it injects is knowledge of how to instrument product analytics for a rapidly evolving product, how best to use that data and what good product usage looks like. "We know what we do best, which is product analysis. We leave the coding and reasoning to Claude," Lakhani said.

**Who should define the agent's behavior?** Pendo had tried frameworks that required writing a great deal of code and constructing graphs and nodes. The sub-agent architecture in Managed Agents allows agents to be defined in plain language, so Pendo's designers and product managers define the sub-agents without having to be engineers.

**Should cost or capability come first?** At the time of the Q&A, Pendo put capability first. All of its tasks ran on the most capable model, which Lakhani did not identify, and the company accepted the token spend. His rule was "Whatever is the smartest, all the time," with optimization deferred.

**Which tools carry the build?** Pendo used Claude Managed Agents together with Claude Code. Anthropic's Q&A reports that with these it took Pendo 3 months to build an AI-native product that processes billions of data points.